**Per-token rates for `claude-opus-4-8`?**

*Input, output, cached reads. And how do they line up against `claude-opus-5`?*

The two models have identical prices. On Claude Opus 4.8 and on Claude Opus 5, a million input tokens costs $5 USD, a million output tokens costs $25 USD, and a million tokens read from the prompt cache costs $0.50 USD.

Don't carry the cache figure over to other models, because the cache read price depends on the model. Claude Fable 5.2, for instance, charges $0.20 USD per million tokens for cache reads, alongside $8 USD for input and $40 USD for output. A move from either Claude Opus model to Claude Fable 5.2 therefore raises input and output rates and lowers the cache read rate.